**Q: Checking before I script this: raw audio from the Zoom Meeting SDK for Linux gets read as 16-bit PCM at 32 kHz, correct? I want WAV files out of it.**

A: Correct, according to the Linux Meeting SDK guide in the Zoom plugin for Claude, which says Zoom uses a 32kHz sample rate. Its commands for playing the file and converting it to WAV are:

```bash
ffplay -f s16le -ar 32000 -ac 1 audio.pcm
ffmpeg -f s16le -ar 32000 -ac 1 -i audio.pcm output.wav
```

`-f s16le` means signed 16-bit little-endian PCM, and `-ar 32000` sets the sample rate. `-ac 1` means mono, and you use `-ac 2` for stereo. The flags are required because raw PCM files have no headers.